A help desk agent receives a ticket from a research programmer: "A colleague at another employer has a speedier option in their terminal assistant. Why is it missing from mine?" The agent wants to know whether to check the laptop's configuration or escalate.

The option is Claude Code's Fast mode, and the answer is short. Fast mode isn't available in the Claude Code command-line tool when it is connected to Claude for Government, where Claude Code is in early access. Its absence is not a sign of a broken install or of missing managed settings, the system-level configuration that sends users to the agency's sign-in.

If the programmer runs `/status` inside Claude Code and **API provider** reads **Cloud gateway**, the agent can close the ticket with that explanation. The same setup also lacks features that require a claude.ai account, such as cloud sessions, Remote Control, and cloud scheduled tasks.